One client of a language-tutoring platform, a publishing house, produces two streams of requests: its editors draft lessons in the tool, and its paying subscribers chat with a Claude-powered tutor built on it. The platform's developer plans to route both streams identically. The publisher applied directly to Anthropic for zero data retention (ZDR) on Covered Models, and its Claude API user profile shows the data retention exemption as `active`.

The two streams need different workspaces. When an approved end customer serves Claude to its own customers, ZDR covers its internal use only. The editors' drafting therefore goes through the workspace with ZDR, while the subscribers' tutor chats remain in the workspace with 30-day retention. A request through the wrong workspace returns no error, so the routing code has to tell the streams apart itself.